`/ai-inventory`, a skill in the ai-governance-legal plugin, gives Claude summaries of the practices that EU AI Act Article 5 prohibits. Among them are subliminal or deceptive techniques that materially distort behavior; exploiting vulnerabilities (age, disability, socio-economic status) to materially distort behavior; social scoring by public authorities leading to detrimental treatment; facial image database scraping from the internet or CCTV; and predictive policing based solely on personality traits. The skill labels these "Summaries, not definitive text" and tags them `[verify against current AI Act text — Article 5]`.